Social posts and videos can be drafted, scheduled and published through a Claude marketplace plugin that returns a delivery receipt for each destination. A video sent to three destinations, for example, would have a receipt for each of the three. The plugin is called A1 Lane, and its listing is at claude.com/marketplace/plugins/a1-lane.